**What actually changed between the first code execution tool and v2?**

The scope of what Claude could do in it. The original code execution tool, launched in beta on May 22, 2025, let Claude run Python code in a secure, sandboxed environment, and Python was the only option. On September 2, 2025, Anthropic launched v2 of the code execution tool, also in beta, as a replacement for that Python-only version.

Version 2 brought Bash command execution and direct file manipulation. Those capabilities included writing code in languages other than Python. If you are reading an older tutorial that describes the Claude code execution tool purely as a Python runner, it describes the first version, which v2 replaced.